Reading what a user and an agent said in a Claude Managed Agents session, as bare text, takes four choices in the `ant` CLI. Name both event types, `user.message` and `agent.message`, each with its own `--type`. Pick out the first block's text from each message with `--transform 'content.0.text'`. Print it unquoted with `--raw-output`. Skip the terminal's default interactive explorer with `--format auto`. When the agent's reply has arrived, these flags go on `ant beta:sessions:events list`:

```bash
ant beta:sessions:events list --session-id <session_id> \
  --type user.message --type agent.message \
  --transform 'content.0.text' --raw-output --format auto
```